**Why a top-up or a nonzero balance may not unblock requests**

Not every credit in a customer's balance can fund requests made through Claude Platform OAuth linked billing (beta), which is why a figure above $0 USD on their Billing page doesn't guarantee success. Newly bought credits aren't always usable at once either, since purchases may need time to apply; if the customer has just paid, resend the request later. In both situations the Claude API keeps answering `402 linked_organization_spend_limit_reached`.